**Comparing Claude.ai, Claude Cowork, and the Claude Platform for legal IT**

The FAQ for CIOs and IT leaders in Anthropic's Claude for legal adoption roadmap is scoped to Claude.ai and Claude Cowork. It mentions the Claude Platform mainly as an alternative, noting that custom applications built there have additional configuration options that the account team handles directly.

| | Claude.ai | Claude Cowork | Claude Platform |
|---|---|---|---|
| Form | Web and desktop chat | Desktop application | API for custom applications |
| Hosting | SaaS hosted by Anthropic | SaaS hosted by Anthropic | Typical route for running inside a firm's own cloud perimeter, via Amazon Bedrock, Google Vertex AI, or Microsoft Foundry |
| Zero Data Retention (ZDR) | Does not apply | Does not apply | Available for approved customers |

Claude Code also offers ZDR to approved customers. The two hosted products are excluded because they are stateful: conversation history, Projects, and Cowork sessions depend on server-side storage.

On the endpoint, Cowork is a signed macOS and Windows application that runs in user space without kernel-level components and updates over standard auto-update channels. MDM (mobile device management) and standard endpoint management tools can deploy and manage it.

Identity controls are shared between Claude.ai and Cowork. Enterprise plans provide SSO via SAML, user provisioning through SCIM, role-based access controls, and admin-managed plugin marketplaces for both.

At the company level, Anthropic is SOC 2 Type II audited and certified to ISO/IEC 42001:2023 for responsible AI management. Its subprocessor list, kept current as it changes, and additional documentation are published at trust.anthropic.com.